**Controlling which models Claude Desktop on 3P offers**

Administrators who shape the model choice in Claude Desktop on 3P (third-party) work in the Connection category of the managed configuration. The model list is set with `inferenceModels`, and disabled models are set with `deniedModels`. Model discovery is governed by `modelDiscoveryEnabled`. The default model effort belongs to `defaultModelEffort`, while always starting with the default model belongs to `alwaysStartWithDefaultModel`. The option labeled "Use 1M wherever it's available" is `modelPrefer1mContext`. Admin Console deployments are supported by all six as well.